Every turn of an agent loop resends the whole growing conversation, so repricing that repeated input matters more than any other single saving Anthropic measured. It led on all models and benchmarks tested, with loop costs falling several-fold when hit rates were high; the size of the effect for a particular project still needs validating. To set it up robustly on the Claude API, place a single explicit breakpoint on the static prefix and let top-level automatic caching handle the tail. The feature is prompt caching.